**Q: Claude Code hook matcher is too coarse. It fires on all Bash calls, I only care about git. Options?**

Set the `if` field on the individual hook handler. On tool events the `matcher` sees only the tool name, while `if` uses permission rule syntax to test the tool name and its arguments together:

```json
{
  "hooks": {
    "PreToolUse": [
      {
        "matcher": "Bash",
        "hooks": [
          {
            "type": "command",
            "if": "Bash(git *)",
            "command": "/path/to/check-git.sh"
          }
        ]
      }
    ]
  }
}
```

With `"Bash(git *)"`, the handler runs when any subcommand of the Bash input matches `git *`, so git doesn't have to be the only command on the line. File tools accept patterns too: `"Edit(*.ts)"` limits a handler to TypeScript files. Each `if` holds exactly one rule, so several conditions need separate handlers.